# How to Get a Zoom User Token with the Authorization Code Flow

These steps follow the zoom-oauth skill in the partner-built Zoom plugin (anthropics/knowledge-work-plugins). They apply to apps that act on behalf of users, the case the skill names User Authorization.

**Before starting, know the app type.** Any individual user can authorize a user-level app, and its access is scoped to that person. An account-level app has to be authorized by a user with admin permissions, and it gains account-wide access through admin scopes.

**1. Send the user to the consent page.**

```
https://zoom.us/oauth/authorize?response_type=code&client_id={CLIENT_ID}&redirect_uri={REDIRECT_URI}
```

Three optional parameters can be added. `state` gives CSRF protection and maintains state through the flow. `code_challenge` is for PKCE (Proof Key for Code Exchange). `code_challenge_method` accepts `S256` or `plain`, and the default is plain.

**2. Collect the authorization code.** Once the user has signed in and granted permission, Zoom redirects to `redirect_uri` and puts the code in the query string:

```
https://example.com/?code={AUTHORIZATION_CODE}
```

**3. Trade the code for tokens.** This step uses a different endpoint from step 1. Consent happens at `https://zoom.us/oauth/authorize`, while the exchange happens at `https://zoom.us/oauth/token`.

```bash
POST https://zoom.us/oauth/token?grant_type=authorization_code&code={CODE}&redirect_uri={REDIRECT_URI}

Headers:
Authorization: Basic {Base64(ClientID:ClientSecret)}
```

An app that uses PKCE adds a `code_verifier` parameter to this request.

**4. Read the response.** It carries an `access_token` with `expires_in: 3600` and a `refresh_token`, as in the skill's sample:

```json
{
  "access_token": "eyJ...",
  "token_type": "bearer",
  "refresh_token": "eyJ...",
  "expires_in": 3600,
  "scope": "user:read:user",
  "api_url": "https://api.zoom.us"
}
```